Who belongs to a Claude Console organization, which workspaces it has, and which Developer API keys call Claude are all matters an admin may prefer to handle in code. A workspace is the unit in which each request to Claude runs, and every organization has a default one. For these three kinds of object, members, workspaces and Developer API keys, the tool for a Claude Console organization is the Admin API.